One teammate at a piano-practice planning app thinks the new line in their activity export came from an automated scan. Another thinks a person was involved. The line is labeled `anthropic_access`.

The second teammate is right. On Claude Platform, an `anthropic_access` event in the Compliance API Activity Feed means that someone at Anthropic viewed the organization's data. These events are produced by Access Transparency. Automated safety monitoring, which checks prompts and responses for misuse with no person seeing the content, generates no such event.

The next question is why the view happened. The team takes the event's reason and looks it up in the Access Transparency reason codes, which describe the types of reasons Anthropic would access content.